**Which beta header turns on adding and removing tools mid-conversation?**

*I've seen two names and I deploy on Vertex.*

On Vertex, send `mid-conversation-tool-changes-2026-07-01`. It is the only one of the two available there, and the same is true on Bedrock Mantle.

Both headers enable mid-conversation tool changes, the Claude API beta for adding and removing tools between turns without losing the cached prefix. They differ in how a tool can be specified:

- `inline-tools-2026-09-15` accepts tools by value, meaning a full definition, or by reference, meaning the name of a tool already declared in `tools[]`.
- `mid-conversation-tool-changes-2026-07-01` accepts references only.

On Vertex or Bedrock Mantle, then, any tool you plan to add later has to be declared in `tools[]` already.